A lightweight screening model helps the limits of a non-promptable Claude offering keep working, where non-promptable means the product enforces restrictions on end customers. It examines two things: the requests end customers send and the replies Claude returns. Whatever falls outside the offering's task is declined. For the request side, Anthropic's guide "Mitigate jailbreaks and prompt injections" shows how to check what end customers send.